**What do I need installed to hack on the Anthropic Rust SDK? Ubuntu box.**

Start with Rust 1.94.1 or later and a C compiler, the two general prerequisites listed in the contributing guide of the Anthropic SDK for Rust (anthropics/anthropic-sdk-rust). The guide points to https://rustup.rs for Rust itself. Because you're on Linux, there are two further requirements: pkg-config and the OpenSSL headers. On Ubuntu, and on Debian too, these come from the packages named `pkg-config` and `libssl-dev`. The guide gives package names only for those two distributions. If you also plan to run the SDK's tests, install Node.js, which the tests need.